Deciding where a capability belongs in a Claude Managed Agents agent definition comes down to what kind of item it is. A custom tool, the agent toolset or an MCP toolset is an entry in `tools`. The connection to an MCP server is listed separately, in `mcp_servers`. A reference to a skill goes in `skills`, where no more than 500 entries are allowed. All three take arrays, and none is required when creating the agent.